`command` and `entrypoint` of the `setup` service behave differently when extra arguments are supplied in a Docker Compose deployment of Claude Platform MCP tunnels (research preview) with programmatic access. The `command`, which holds the `init` arguments, is replaced by whatever you add to `docker compose run --rm setup`. The `entrypoint` stays. As a result, this line:

```bash
docker compose run --rm setup renew-cert --output=dir:/data
```

executes `/setup renew-cert --output=dir:/data`.